A board-game café runs a Claude assistant that answers rules questions. Its developer has been tagging test runs in a notebook: this one touched the prompt, that one touched the rulebook lookup tool, another touched the Python glue.

The claude-api skill's eval report has a place for that. A variant directory (one tested version, named `baseline` or `v<N>`) may contain an optional `summary.json` with four keys: `description`, `label`, `target` and `suspicious`. The `target` key takes one of four values: `"system_prompt"`, `"skill"`, `"tools"` or `"code"`.

The notebook entries map directly. A prompt edit gets `"target": "system_prompt"`, a change to the lookup tool gets `"target": "tools"`, and a change to the glue gets `"target": "code"`.

Skipping the file is allowed. When `summary.json` is absent, the report builder falls back to the first line of the variant's `change.md`.